Ten minutes is the token lifetime to keep, and the scope also needs no change. What does need attention is the Subject pattern under Advanced match options: it should read `<subject>:*`, where `<subject>` is the repository's OIDC subject. The Claude Console prefills the form that has no IDs, and that must be swapped out when the repository uses a different form. The rule is then enabled in the chosen workspace only. These settings complete the workload identity federation rule for the Claude Security Plugin's GitHub Action.